A brewery's batch calculator asks Claude, through the Claude API, how much of each ingredient to order for a scaled-up recipe. One answer comes back with a malt quantity that the head brewer says can't be right. The developer's logs hold only the final figure, with no hint of how it was reached.

Chain-of-thought verification addresses this. The developer uses thinking with `display: "summarized"`, so the response includes `thinking` blocks holding a summary of Claude's reasoning. When an answer looks wrong, reading those blocks can reveal faulty logic or a bad assumption. In the brewery's case, the summary might show that the batch volume was taken in the wrong unit, which would tell the developer what to clarify in the prompt.

The technique is one of the advanced ways to reduce hallucinations. It doesn't eliminate them, so critical quantities still deserve validation.